**Is Field monitor locked to one week of news? And is it blogs only, or does it look at papers too?**

Neither limit applies. The instructions of the Field monitor agent, a Claude Managed Agents quickstart, take two inputs: a topic and a lookback window, meaning how far back to search. Seven days is the default window.

For posts in that window that match the topic, the agent is told to search arXiv, Hacker News, lobste.rs and high-signal blogs. The blogs named are OpenAI, Anthropic, DeepMind and the well-known substacks, and arXiv brings papers into scope. The template's weekly deployment requests the default length with the message "Run your scan for the past 7 days and write this week's digest."